The lead of a tenant-repairs triage service asks a junior developer for a go/no-go list before their agent moves to a new Claude model. The agent runs on Claude Managed Agents (beta), where five preparation steps come before the update:

1. **Check access.** The workspace must be able to use the model, have high enough rate limits for it, and meet any data retention requirement.
2. **Review prompts.** Use the new model's prompting guide to draft changes to the system prompt, skills and messages.
3. **Handle refusals.** On `session.status_idle`, treat the turn as refused if `stop_details` or `stop_reason` has the type `refusal`.
4. **Check progress updates.** On some models, such as Claude Opus 5.5, longer text between tool calls might arrive as a textless `agent.thinking` event.
5. **Test on a copy of the agent.** Run typical tasks on both agents and compare results, cost and latency.